Vineyard managers type requests such as "water the east block for twenty minutes" into an irrigation app, and Claude, called through the Claude API, turns each one into a tool call with a zone and a duration. The first prototype hands those two values directly to the valve controller.

A step is missing there. The values in a tool call are inputs that Claude generated, and an application should always validate them before executing the tool. The check belongs in the app's own code and runs on every call, ahead of any action. In Python it might look like this:

```python
ZONES = {"east", "west", "north"}

def check_watering(tool_input):
    if tool_input.get("zone") not in ZONES:
        return "Unknown zone. Valid zones: east, west, north."
    minutes = tool_input.get("minutes")
    if not isinstance(minutes, int) or not 1 <= minutes <= 60:
        return "minutes must be a whole number from 1 to 60."
    return None
```

The valve opens only when `check_watering` returns `None`.